After a weekend upgrade, the platform team behind a hotel booking assistant decides to return to the previous version. Their agents' tool access is configured across many credential stores created by different developers, and nobody has a complete list.

On self-hosted Claude Managed Agents, those stores are vaults. Entries of type `wag` belong to workload authorization grants, the beta feature through which the server obtains an OAuth access token for each agent to call a protected MCP server. A restore can remove such a credential, so the team needs a copy to compare against afterward.

Before rolling back, the team saves the API's record of each active `wag` credential. The caller must be able to read every vault, and an `admin` is one such caller. The complete rollback steps are in the documentation inside the archive of the release being left.